A father has finished setting up a pocket computer kit with his daughter, and now she wants a little creature that lives on its screen. He worries that every new idea means reinstalling the firmware from scratch.

It does not. After onboarding with the cwc-makers plugin for Claude Code, which sets up the M5Stack Cardputer-Adv from the Code-with-Claude Makers kit, he can ask Claude to build whatever they want next. A pixel pet is one of the plugin's own examples, along with a magic 8-ball and a weather ticker. Claude writes the app in MicroPython and pushes it to the device without re-flashing.

The plugin's `/cardputer-buddy` skill covers this stage of iterating on apps after onboarding. He can invoke it directly, and Claude also triggers it automatically when it is relevant.